A notification deadline is never guessed when the customer's contractual terms cannot be found. The escape notification, the notice drafted when suspect parts are at a customer, is prepared anyway, just without a computed deadline, and the user is asked where those terms are recorded. This is the fallback that `ncr-writeup`, the nonconformance-report skill in the Claude for Manufacturing plugin, prescribes for missing contractual terms.